**Hint requests missing from a word game's monitoring**

Players of an online word game can ask for a hint, which the server generates with `claude-opus-5-6` through the Anthropic TypeScript SDK. The on-call engineer watches the game in an observability platform and currently pushes a hand-written event to it after every hint, forgetting to do so whenever a new call site appears.

The SDK's OpenTelemetry tracing covers this need. One condition switches it on: the application must register an OpenTelemetry tracer provider, the component through which an app produces its traces. After that, the SDK emits a span, the record of one operation in a trace, for each request it sends, so hint calls written next month are covered too. Delivering those spans to the observability platform is a further setup step, explained in Anthropic's guide to setting up OpenTelemetry with the Anthropic SDK.